Gareth has administered Unix systems for twenty years. He hears that the Model Context Protocol (MCP) is getting filesystem-style operations and starts a checklist of every POSIX filesystem call his migration tools use, expecting each to get a counterpart.

The charter of the MCP Filesystems Working Group rules out that expectation. A complete mapping of POSIX, or of another operating system's filesystem API, is out of scope. The group will select the semantics that fit a client-server protocol, and it will document the rationale for any exclusions.

Some familiar names do appear as topics for MCP Resources, the protocol's URI-addressed content: a one-level listing analogous to `readdir`, a `stat` metadata read, and the question of whether `seek` can be supported. Gareth should plan for a selected subset, and look to the group's documented rationale when a call on his list is left out.